A procurement officer at a wealth management firm is summarizing AI vendors for her committee and wants to record what Anthropic says about security and about the use of customer data. Anthropic's financial services guide to building autonomous AI agents gives her two items to note. One is SOC 2 Type II certification. The other is a guarantee that a customer's data never trains the model. The guide presents these together as the reasons a financial institution can deploy AI without compromising security or intellectual property. Both appear in its discussion of Claude and of building trust, which opens by saying that stakeholders need to trust AI decisions. In her summary she would list the certification by its exact name, SOC 2 Type II, and attribute both points to Anthropic's guide.